`deletion_protection` is an argument in the Anthropic Terraform provider that blocks destroying or replacing a resource. While it is on, the provider stops with an error. If `terraform destroy` would remove a protected resource, or if deleting a resource block from the configuration would do so, the plan fails and nothing is destroyed. Certain configuration changes replace a resource, and a plan containing such a change to a protected resource fails too.